`GET` by email and `DELETE /v1/organizations/users/{user_id}` are the two Admin API calls that offboard a Claude Enterprise employee. The lookup needs `read:members` and supplies the `id`, shown here in the Python SDK:

```python
client = anthropic.Anthropic()

users = client.organization.users.list(email="departing@example.com")
for user in users:
    print(f"{user.id}: {user.email} ({user.role})")
```

The `DELETE` request needs `write:members`. It removes the member and returns their seat, if they had one, to the pool. For someone who never joined, the lookup finds no member, so list the invites and withdraw that person's `pending` invite.